An administrator of Claude Desktop on third-party (3P) who has set only `chatSessionRetentionDays` may find idle home-screen conversations never being deleted automatically. With Unified Claude on, a conversation started from the home screen is a task on devices that can run tasks, and the chat key applies to Chat conversations. The chat key should stay in place for those. Deleting the home-screen conversations that are tasks takes a second key, which also governs users' other tasks: `taskSessionRetentionDays`.